To curb misuse and keep capacity manageable, the Claude API restricts an organization's usage along two dimensions, money and request volume. How much cost the organization can run up on API usage in a month is bounded by what are called spend limits. How many requests it can send within a defined period of time is bounded by rate limits. A question about the monthly bill therefore concerns the first type, and a question about request frequency concerns the second.